**Handling CI failures and review feedback after the PR exists**

When CI fails or a reviewer leaves comments on a pull request made from a Claude Code cloud session, return to that session, since creating the PR doesn't end it. Copy the failure output or the reviewer's remarks into the chat and ask Claude to deal with them. If you would prefer that Claude watch the PR automatically instead of waiting for you to paste things in, use Auto-fix pull requests.